Subtract `iat` from `exp` in the decoded Microsoft Entra token of a pod that uses Entra Workload Identity on Azure Kubernetes Service (AKS). A result above 7,500 seconds can come from Continuous Access Evaluation (CAE) or a tenant token-lifetime policy extending the `client_credentials` token. With the issuer's limit at `7500`, the Claude API's Workload Identity Federation exchange then returns `401` `Authentication failed`. On the **Issuers** tab of the Claude Console's Workload identity page, edit the issuer and increase `max_jwt_lifetime_seconds` to match, knowing that a leaked token then remains exchangeable longer.